**A Claude Fable 5.1 tool loop built in four commits (Anthropic Python SDK)**

**Commit 1: seed the history.** The conversation opens with the user's request and nothing more. This agent will later send a reminder to batch tool calls, but the first copy of it appears only after the first tool results go back.

```python
messages = [
    {"role": "user", "content": "Summarize pyproject.toml and README.md."}
]
```

**Commit 2: call the beta endpoint.** The reminder will be a turn-scoped system message, a `role: "system"` entry with `clear_at: "next_user_message"` that the API clears once a later user message exists. The feature is in beta, so the request goes through `client.beta.messages.create` and the header name is given in the `betas` list. Here `client` is `anthropic.Anthropic()` and `tools` is the list of tool definitions.

```python
while True:
    response = client.beta.messages.create(
        model="claude-fable-5-1",
        max_tokens=16000,
        betas=["mid-conversation-system-clear-at-2026-08-21"],
        tools=tools,
        messages=messages,
    )
```

**Commit 3: record the reply, then decide whether to stop.** The assistant turn is saved untouched, with its thinking blocks. The check comes second, so the last reply is in the history too. Any stop reason other than `"tool_use"` ends the loop; otherwise the code goes on to run the tools and send their results.

```python
    messages.append({"role": "assistant", "content": response.content})
    if response.stop_reason != "tool_use":
        break
```

**Commit 4: print the answer.** Once the loop has ended, `response` is the last reply. The line below takes the first block whose type is `"text"`, and its second argument supplies an empty string when the reply has no such block.

```python
print(next((block.text for block in response.content if block.type == "text"), ""))
```